For practicing financial work with Claude's Skills, sample data is available in two CSV files and two JSON files. Quarterly P&L, balance sheet and cash flow figures are in `financial_statements.csv`, while a department budget with variance analysis is in `budget_template.csv`. An investment portfolio with performance metrics is in `portfolio_holdings.json`, and KPIs with operational metrics are in `quarterly_metrics.json`. All four ship in the `sample_data/` directory of the Claude Skills Cookbook.